The `compartment_id` attribute of the Anthropic Terraform provider's `anthropic_beta_workspaces` data source, which identifies a Workspace's encryption compartment, has a particular role on Claude Platform on AWS. For organizations elsewhere, the required configuration of a customer-managed encryption key (CMEK) includes a separate value used during key validation. Claude Platform on AWS has no separate validation value: the organization's own key is validated against the Workspace's own `compartment_id` when it is attached. If the key policy uses the compartment condition, this value must be added to it before the key is attached.